Repeating a request that creates something risks making a second copy, so the Anthropic Go SDK doesn't treat all methods alike. Some create methods, `client.Beta.Agents.New()` for one, are tried again in fewer situations than the rest. Most other calls to the Claude API follow the broader rule: a dropped connection, a timeout, or a response with status 408, 409, 429 or any 5xx leads to another attempt. `client.Messages.New()` belongs to this broader group.